A composer is scoring a friend's sprawling RPG Maker MV adventure and wants neighboring areas to share musical themes. To plan that, he has to see all the locations at once and which ones lead to which. Opening maps one by one has not given him that overview.

The `/world-map` command answers this. It is one of five commands in RPG Maker Helper by oasis-b, a read-only plugin listed in the Claude marketplace for RPG Maker MV and MZ projects. With the plugin added to Claude, the command is:

```
/world-map
```

It draws every RPG Maker map, and how the maps connect, as a diagram. The composer gets the complete set of maps together with the links between them. If he later needs detail on a single location, the same plugin's `/explain-map` command walks through one map's exits, events and what happens where.